The `content` of an async tool's `tool_result` on the Claude Messages API should repeat what identifies the work, such as the package name, in failed and stopped results too. That can help Claude tell calls apart. Real tool output is untrusted text, so the content should say where it came from and escape angle brackets, `<` to `&lt;` and `>` to `&gt;`. An error that quotes the output needs the same treatment. In Python:

```python
content = f"Output of the tests of {package}:\n" + output.replace("<", "&lt;").replace(">", "&gt;")
```